**Q: How do I get tool arguments to stream eagerly on Claude Sonnet 5.6? On Claude Sonnet 4 a single beta header switched it on for everything.**

A: On Claude Sonnet 5.6 the setting moves from a request header to the individual tool. Messages API code coming from Claude Sonnet 4.5, Claude Sonnet 4, or Claude Haiku 4.5 should stop sending the `fine-grained-tool-streaming-2025-05-14` beta header. In its place, add this field to each user-defined tool (a tool that you define yourself) that needs the behavior:

```json
"eager_input_streaming": true
```

Delete the old header even if your current requests succeed with it. On Claude Sonnet 5.6, a request that carries the header together with a computer use or browser use toolset returns a 400 error.